**I always leave off the `@marketplace` part when installing Claude Code plugins, since it searches everything anyway. Does adding it change anything?**

It changes whether the catalog is fresh. A marketplace is a plugin catalog that Claude Code keeps a local copy of. With no marketplace named, the shell command `claude plugin install` looks through the copies it already has and doesn't refresh them first. The in-session `/plugin install` does a little more, but it refreshes only the marketplaces that have auto-update on. A plugin missing from a stale copy therefore won't be found.

When you name the marketplace, Claude Code refreshes it before the lookup:

```text
/plugin install <name>@<marketplace>
```

The refresh can still be skipped in some cases, such as when you're offline.